**Scheduled work tab (Claude Tag Activity page)**

The **Scheduled work** tab lists Claude Tag routines, the scheduled work that members have set up in channels across the organization. It sits on the Activity page in admin settings, which opens for Owners of the Claude organization. A **Scope** filter narrows the list. Each row has a **⋮** menu with actions such as **View details**, **Pause** or **Resume**, and **Delete**.